A bookstore's back-office chat joins all tool output into one string, which worked until a remote tool began returning a caption together with a chart.

With the MCP connector's beta image support (header `mcp-client-2026-11-21` on the Messages API), the output of a remote Model Context Protocol tool arrives as an `mcp_tool_result` block. Its fields are `type`, `tool_use_id`, `is_error` and `content`, and `content` can hold text and images together:

```json
{
  "type": "mcp_tool_result",
  "tool_use_id": "mcptoolu_014Q35RayjACSWkSj4X2yov1",
  "is_error": false,
  "content": [
    {"type": "text", "text": "Revenue by quarter"},
    {
      "type": "image",
      "source": {
        "type": "base64",
        "media_type": "image/png",
        "data": "iVBORw0KGgoAAAANSUhEUgAA..."
      }
    }
  ]
}
```

The chat interface should walk through `content` item by item, printing `text` blocks and decoding each image's base64 `data` according to its `media_type`. A `text` block may also be a stand-in for an image that the API left out.